**Computer Use returns a screenshot on each tool call**

Computer Use, when testing a web application, works through tool calls with actions such as `screenshot`, `left_click` and `type`. Every one of these calls returns a screenshot. The image gives Claude immediate visual feedback about the current state of the interface, and this constant feedback loop lets it understand what is happening and adjust its next action.